# Troubleshooting: a Claude Code self-hosted runner exits right after it starts

**Applies to:** Claude Code self-hosted environments, in public beta on Team and Enterprise plans. A runner is the process you deploy inside your own network to run Claude Code cloud sessions.

**Symptom:** the runner has exited immediately after starting, several times in a row.

Stop restarting it and work through these four checks first.

1. **Read the last `[runner:fatal]` or `error:` line.** The runner states its reason for stopping on that line.

2. **Compare the supervised environment with your shell.** When the runner comes up fine by hand but dies under its supervisor, such as systemd or a container orchestrator, look for differences in four places: the user, the home directory, the `PATH`, and the memory limit. Both `--configure-git` and the Anthropic git proxy depend on finding git on the `PATH` and on being able to write `~/.gitconfig`.

3. **Verify the environment secret.** A secret that was revoked or typed incorrectly produces a line containing this text:

   ```text
   RegisterRunner auth failed
   ```

4. **Look at the environment's Activity tab.** Go to the **Cloud environments** page at claude.ai/admin-settings/cloud-environments, open the environment, choose **Activity**, and switch to the **Runners** view. A stream of new runners, none of which takes any work, shows that your supervisor is restarting the runner over and over.

For guided diagnosis on the machine itself, run the runner's doctor subcommand on the runner host.